# Review: a hand-written AWS sign-in configuration for Claude Platform on AWS

A colleague wrote these settings by hand, without exporting them from the app, to connect Claude Desktop on 3P (19.9903.0 or later) to Claude Platform on AWS through AWS sign-in, which uses IAM Identity Center.

| Key | Submitted value |
| - | - |
| `inferenceCredentialKind` | `static` |
| `inferenceAnthropicAwsRegion` | `us-west-2` |
| `inferenceBedrockSsoStartUrl` | `https://d-xxxxxxxxxx.awsapps.com/start` |
| `inferenceBedrockSsoRegion` | `us-west-2` |
| `inferenceBedrockSsoAccountId` | `123456789012` |
| `inferenceBedrockSsoRoleName` | `ClaudeInference` |

**Missing provider.** A hand-written configuration must set `inferenceProvider` to `anthropicAws`.

**Wrong credential kind.** `static` means an API key. AWS sign-in is `interactive`. The remaining values are `vendor-profile` for an AWS profile and `helper-script` for a helper script.

**Missing workspace ID.** All methods need both the workspace's region and `inferenceAnthropicAwsWorkspaceId`, whose value begins with `wrkspc_`. Only the region is present.

**Missing models.** AWS sign-in needs `inferenceModels`, as AWS profiles do. Use Claude API model IDs such as `claude-sonnet-5-5`. If the list is copied from an earlier Amazon Bedrock setup, replace every Bedrock model ID.

**Verify the SSO region.** `inferenceBedrockSsoRegion` is the region where IAM Identity Center is turned on. It can differ from the workspace region, so confirm that the value wasn't simply copied.

**Leave the `Bedrock` names alone.** The four SSO keys are spelled correctly. The Amazon Bedrock provider uses the same keys, which explains the names. Their values also have the right form: the AWS access portal's address, a 12-digit account ID, and the permission set's name. If `ClaudeInference` is a role reused from Bedrock, give it the Claude Platform on AWS policy.